A product manager is building an agent to answer questions about her company's software. She wants it to look things up only on the company's own site, including its help subdomain, and not across the whole web.

In Claude Managed Agents, the built-in `web_search` and `web_fetch` tools can be limited through their `configs` entries in the toolset. The launch-your-agent reference shows this shape:

```json
{"type": "agent_toolset_20260401",
 "configs": [{"type": "web_search", "name": "web_search", "allowed_domains": ["example.com"]},
             {"type": "web_fetch",  "name": "web_fetch",  "allowed_domains": ["example.com"]}]}
```

Each entry takes either `allowed_domains` or `blocked_domains`, one or the other. Values are plain hostnames, and they cover subdomains, so listing her main domain also includes the help site. Each tool has its own entry, so she sets the list on both.